Some legal requests belong with a different tool than Westlaw Deep Research, for example the traditional Westlaw search box or Litigation Analytics. In those cases Claude's instructions are to give a short explanation that Deep Research is not the right fit and to name the suggested alternative. Once that referral is made, no further attempt to use Deep Research for the same task should follow. This handling comes from the CoCounsel Legal plugin's `cocounsel-legal:deep-research` skill.